Before recommending anything to her clients, Luiza, a personal finance coach, likes to see how much of someone's banking a tool touches. A client who banks with PicPay asked her whether the bank's add-on for Claude reaches only the balance or more.

The PicPay plugin's page on the Claude marketplace lists 17 tools, and their names show the range. One concerns the account balance (balance_account_get), one statements (statements_list) and one bill slips (bills_slips_list). Five names concern cards and card invoices, starting with cards_list. Investments and piggy banks have one each, investments_list and piggy_list. Three tool names begin with pix_ and relate to Pix, and four begin with open_finance_ and relate to Open Finance.

Luiza can tell her client that the listed tools go well beyond the balance, with cards, Pix and Open Finance making up 12 of the 17.